An agency's software request form offers two choices for installer type, MSI or EXE, and has a required box for silent-install switches. Nadia, who is submitting Claude Desktop for a Claude for Government deployment, cannot fill in either field truthfully.

The Windows package for Claude Desktop is MSIX, which is neither MSI nor EXE. Because her intake process names those two formats specifically, Nadia should confirm with its owners that MSIX is accepted before she goes further. For the switches box, the answer is that there are none: an MSIX package takes no vendor-specific switches. It installs without prompts when a management system, such as Intune or Configuration Manager, deploys it.